A fishing co-op wants a small command that asks its catch-report agent a follow-up question and prints the answer. The developer isn't sure whether to ask first or listen first.

Listening comes first. On a self-hosted Claude Managed Agents server, a session's event stream delivers only the events that come after it opens. In the Python SDK, the `send` call therefore goes inside the open stream:

```python
import os

from anthropic import Anthropic

client = Anthropic()
session_id = os.environ["SESSION_ID"]

with client.beta.sessions.events.stream(session_id) as stream:
    client.beta.sessions.events.send(
        session_id,
        events=[
            {
                "type": "user.message",
                "content": [{"type": "text", "text": "Total today's catch."}],
            },
        ],
    )

    for event in stream:
        if event.type == "agent.message":
            for block in event.content:
                if block.type == "text":
                    print(block.text, end="")
        elif event.type == "session.status_idle":
            if event.stop_reason.type != "requires_action":
                break
        elif event.type == "session.status_terminated":
            break
```

The reply is in the text blocks of `agent.message` events. Run this once the session is idle.